Mythos 5.2 and Fable 5.2 are two names in the Claude lineup for a single underlying model. Claude Mythos 5.2 carries over every specification of Claude Fable 5.2, including the 1M-token context window and the 128K maximum output, and it is billed at identical rates. What sets it apart is eligibility: only organizations verified through one of Anthropic's verification programs can use it. The Cyber Verification Program is one example of such a program.